Claude Duet (research preview) sends four kinds of messages in the person's main thread. The morning brief picks what most needs attention across email and calendar, and Claude Duet can start first steps like drafting replies for review. Task updates report on its work and follow up on threads that have gone quiet. Messages about something it noticed come from checking connected apps every few hours between tasks. Requests for approval appear when it checks in before an important action, like sending an email or making a purchase.